A museum's exhibit-research agent ran for months on self-hosted Claude Managed Agents with the publicly known sample server API key. The administrator wants to replace the key and also learn whether a stranger used it. The restart that applies the new key wipes the logs holding that evidence, so she captures them beforehand.

On Kubernetes:

```bash
kubectl -n cma-server logs -l anthropic.com/role=server --prefix --tail=-1 > incident.log
```

On Docker Compose, from the running release's Compose directory:

```bash
docker compose logs --no-color > incident.log
```

With `incident.log` saved, she restarts the server and reviews the file for misuse. She also revokes every environment key she can't account for and inspects agents and vault credentials for changes. The documentation in the new release's archive lists more checks for a leaked key.